**Q: How many end-to-end scenarios does a build plan need in the riv2025-long-horizon-coding-agent-demo project, and what does the agent do with them?**

The `final_integration_test` part of `BUILD_PLAN_TEMPLATE.md` in `anthropics/riv2025-long-horizon-coding-agent-demo` asks for 8-12 end-to-end user scenarios that exercise the full application. That file is the template Claude reads when helping users create a project's `BUILD_PLAN.md`. Every scenario should have three components: a description of the workflow, step-by-step actions, and the expected outcomes at each step. According to the template, the scenarios become the acceptance criteria for the demo's agent, and they guide test writing. The repository is an archived demo built for AWS re:Invent 2025 and is no longer maintained.